Nineteen tools make up the toolset of one Claude marketplace plugin for eSentire Atlas. Their names range across several subjects: organizations and child customers, signal data, missing patches, vulnerabilities, assets, findings and tickets. The plugin that bundles all 19 is atlasFindings, whose stated purpose is to search, investigate and act on Atlas data.